# Decision guide: restricting Claude Desktop with managed configuration

Each goal below maps to a managed configuration key, with the behavior reported for Claude Desktop v18.19841.1 (2026-12-01).

**You want your own MCP server to control which pages web fetch reaches.**
Set `replacesBuiltinTools` on that server's entry in `managedMcpServers`. The entry can be local or remote. Web fetch then gets every page through a tool of that server, and the server decides what is reachable. Choose exactly one server, because web fetch turns off if several have the setting. Check device versions too: it works from 6.28899.6, and 6.28899.2 only turns web fetch off. The setting was first added to the configuration reference in v18.19841.1.

**You want scheduled tasks to stop running.**
Set `scheduledTasksEnabled` to `false`. Do not expect the pages to vanish for everyone. From v18.19841.1, Scheduled in Cowork and Routines in Code stayed available while a person had tasks saved on the computer. Each page lists those tasks with only a Delete button, and the tasks still do not run.

**You want to lock a few app behaviors and leave the rest to users or your server.**
Write an MDM profile that holds only app-behavior keys, such as `disableAutoUpdates`, `egressProxyUrl` and `disableWslSessions`. Since v18.19841.1, such a profile has won only for the keys that it names and the keys that could undo them. Other user and server values apply from that version's first launch.

**You want to lock one more app behavior.**
Add that key to the profile, since an unnamed key is not enforced unless it could undo a named one. Check the value as well. A named key with an empty or unreadable value still overrides what the user or server set for it.